An empty new-session composer, a Claude Code session that already exists, and a composer filled in with a GitHub repository, branch and prompt text can each be reached from an https link rather than a `claude://` one. With the Claude mobile app installed on iOS or Android, the destination appears in the app; without it, the browser shows it. Access to Claude Code is still a requirement. The links that do this are universal links, which start with `https://claude.ai/code/`.